**Q: So my team wants to build a marketing tool that makes short videos and posts them to social media. How would we lay that out with Claude without writing one monster prompt?**

Use a chaining workflow, which splits the job into smaller steps that run in order. One layout has six steps:

1. Find related trending topics on Twitter.
2. Select the most interesting topic (using Claude).
3. Research the topic (using Claude).
4. Write a script for a short-format video (using Claude).
5. Use an AI avatar and text-to-speech to create the video.
6. Post the video to social media.

Steps 2, 3 and 4 are separate, focused requests to Claude. The remaining three steps show that a chain can mix Claude requests with other kinds of processing.